**Q: I've built an MCP connector and want it listed in Anthropic's directory for Claude. Is there anything that tells me what reviewers look for before I submit?**

Yes. Anthropic publishes a connector pre-submission checklist for authors preparing a directory submission. It covers what reviewers test on an MCP connector, including tool design, prompt-injection patterns, and functional quality. It is organized around the most common rejection reasons, so you can fix those problems ahead of time.

The full legal text behind the criteria is the Anthropic Software Directory Policy: https://support.claude.com/en/articles/13145358-anthropic-software-directory-policy

Check what you're actually submitting, too. If it's a plugin rather than an MCP connector, use the separate plugin pre-submission checklist instead.